# Reviewing a PAC rollout for Macs running Claude Desktop on 3P

An administrator proposes this rollout: macOS devices get a PAC (proxy auto-configuration) script from a plain `http://` address, and the script returns a SOCKS-only answer for the company's inference gateway. A review finds two problems.

**1. The script address.** On macOS, the sandboxed shell, where the commands for a task such as `curl`, `pip` and `npm` execute, evaluates the PAC script itself and needs its own copy. macOS can refuse to download that copy from a plain `http://` address. The app window is then proxied while the shell has no proxy. When this happens, the app's logs contain:

```text
PAC fetch from … refused: macOS requires https for this address (App Transport Security)
```

Requested change: serve the script over `https://`.

**2. The rule for the inference host.** The agent is the Claude Code engine that the app runs for sessions in the Claude and Code tabs. It does not evaluate the script. The app asks which proxy applies to the inference endpoint and passes the result on. A SOCKS-only answer, like a `DIRECT` answer, can leave the agent connecting directly even though the app's own requests go through a proxy. `main.log` shows a `Skipping SOCKS proxy entry` line when the OS returns a SOCKS answer.

Requested change: edit the PAC rule for the inference host so that it returns an HTTP proxy. Alternatively, pin a proxy by setting `egressProxyUrl` in managed configuration. With the key pinned, `main.log` records at startup that the OS proxy settings are ignored.